Anyone who needs doublets removed, ambient RNA corrected, cell cycle phase scored or batches corrected in single-cell RNA-seq data has to turn to separate tools, such as scDblFinder, SoupX, scanpy's `score_genes_cell_cycle` or Harmony. None of these four steps is part of the quality control workflow of the single-cell-rna-qc skill, which ships in the bio-research plugin of Anthropic's knowledge-work-plugins repository. The skill's guidelines treat them as advanced considerations and describe them for reference.